A concierge bot for coworking spaces uses Claude in Microsoft Foundry, on a deployment hosted on Anthropic. Wanting one identity per space, the developer aims a setup script at `/v1/user_profiles` on the Foundry side.

Those endpoints are not available on Microsoft Foundry. User profiles, which attribute requests to end customers, are created in an organization on the Claude API instead. That organization's credentials only manage the profiles; requests to Claude keep using the Foundry credentials.

A link has to join the two sides. The organization that holds the Foundry resource must be linked to the Claude API organization, which the Anthropic account team arranges. Until then, any request carrying a user profile ID from that Claude API organization returns a `400`. After the link exists, the ID goes in the `anthropic-user-profile-id` header.